A user who is not sure where to start on a video can choose from 50+ templates for podcast clips, travel montages, launch videos, product showcases and other formats. The pacing, order and text can then be refined. These templates belong to Cardboard, an AI video editor in the Claude marketplace, and Cardboard calls them recipes.